During code review on a real-estate listing writer, a new teammate leaves a comment beside the model name: "Does this string always mean one fixed version, or is it a nickname that points somewhere?" The two senior developers give different answers from memory, and the pull request stalls.

Claude Platform has a page written for this question, titled "Model IDs and versioning." It explains how Claude model IDs, aliases, and pinned snapshots work:

https://platform.claude.com/docs/en/about-claude/models/model-ids-and-versions

A model ID is the string that selects a model, and it can vary by platform. Claude Opus 5 is `claude-opus-5` on the Claude API, `anthropic.claude-opus-5` on Amazon Bedrock, and `global.anthropic.claude-opus-5` on Amazon Bedrock (bedrock-runtime). To learn how IDs like these relate to aliases and pinned snapshots, the team should read the "Model IDs and versioning" page and link it in the review thread.